**Q: I administer a lot of GitHub repositories. Can I make Claude Approvals a required check on all of them in one go?**

Only on the ones that a policy applies to. Require the **Claude Approvals** check in a repository whose default branch has a root policy file (`.claude/approvals.yml`), or that a rule in your organization policy matches. In other repositories, a required check can block merges.

For each repository that fits, set GitHub to require status checks to pass on the default branch and on every other branch that the check should gate. Add **Claude Approvals** to the required checks, and select the Claude app that reported it as the source. This takes admin access to the repository, and a private repository also needs a paid GitHub plan.